**One request setting, several models**

A veterinary clinic's scheduling tool pastes "reason carefully first" at the top of every prompt. Its developer plans to run the same code on `claude-opus-5-5` and `claude-haiku-5-5`.

Claude Platform has a feature for this goal. Thinking lets Claude reason through a problem before answering, and a Claude API request configures it with the `thinking` field. Both models support thinking, which is a stable feature.

She should not assume that one setting carries over, because what a given `thinking` value does depends on the model. Thinking also brings display defaults and limits, so she checks these for each model she calls.

Two cost rules apply as well. Thinking tokens are billed as output tokens under every `display` value, so hiding the text saves nothing. `max_tokens` is a hard limit on thinking and text together, and a value that is too low cuts off the answer.